**`a watch doesn't carry over when a session is resumed`**

`a watch doesn't carry over when a session is resumed` appears as a reason in Claude Code's `Stopped watching` line. It means that the process that ran the watch has ended, for example because you closed the terminal. A watch is Claude's ongoing work on a pull request, started after `/ship`'s review or by `/steward`. Running `claude --continue` in your shell brings the conversation back, but it comes back without the watch.